Anthropic's November 2025 CLAUDE.md guide advises users of Claude Code to "Give Claude a map" of the codebase. The map in the CLAUDE.md context file consists of a project summary, a high-level directory structure such as a simple tree output, the main dependencies, architectural patterns (domain-driven design, microservices or specific frameworks, for example) and any non-standard organizational choices. Claude uses it to make better decisions about where to find code and where to make changes.